**Which final-year numbers does the initiating-coverage DCF Inputs tab call out separately?**

Four of them, under the heading Terminal Year Metrics: revenue, EBITDA, EBIT and unlevered free cash flow (FCF). They all refer to the last projection year, which is 2029E in the template. The block sits beneath the unlevered FCF build on the DCF Inputs tab that Claude is told to create in Task 2 (Financial Modeling) of the initiating-coverage skill, from the equity-research plugin in anthropics/financial-services. The tab prepares inputs for the Task 3 valuation.

```
Terminal Year Metrics:
  2029E Revenue         $X,XXX
  2029E EBITDA          $XXX
  2029E EBIT            $XXX
  2029E Unlevered FCF   $XXX
```